`.claude/launch.json` is the file to edit when you want to customize how the preview server starts in the Claude Desktop Code tab, for example to use `yarn dev` in place of `npm run dev` or to change the port. It supports JSON with comments. A basic file looks like this:

```json
{
  "version": "0.0.1",
  "configurations": [
    {
      "name": "my-app",
      "runtimeExecutable": "npm",
      "runtimeArgs": ["run", "dev"],
      "port": 3000
    }
  ]
}
```